**Q: I'm assuming Zoom's GraphQL endpoint sits under the same `/v2` path as the REST calls. Correct?**

No, the two are versioned separately. According to the API Architecture reference in the Zoom Plugin, a partner-built Claude plugin for Zoom integrations, every Zoom REST API request uses HTTPS with API version `/v2` in the path:

```
https://api.zoom.us/v2/
```

GraphQL has its own versioned endpoint, which carries `/v3` instead:

```
https://api.zoom.us/v3/graphql
```

The host `api.zoom.us` is the same in both URLs, but the version segment differs. A REST call such as `GET /v2/users/me` goes to the first address, and GraphQL requests go to the second.